**`input_schema`: the parameter contract of a Claude tool**

`input_schema` is the JSON Schema object in which a user-defined Claude API tool declares the parameters it expects. This one defines a single mandatory string:

```json
{
  "type": "object",
  "properties": {
    "ticker": {
      "type": "string",
      "description": "The stock ticker symbol, e.g. AAPL for Apple Inc."
    }
  },
  "required": ["ticker"]
}
```

A property left out of `required` is optional. A `get_weather` tool with `location` and `unit` properties and `"required": ["location"]` therefore treats `unit` as optional, while `"enum": ["celsius", "fahrenheit"]` restricts `unit` to those two values.